During code review at a trivia-night content service, Lucía notices that a provisioning script reuses one variable for every project number. The service calls Claude from one Google Cloud project, while its bucket lives in another.

The script configures Enterprise Frontier Safeguards (EFS), a beta (Preview in Google Cloud's terms) that stores retained prompts and responses in the platform's own bucket. Its data controls update has two separate slots for project numbers. The first argument is the number of the project that calls Claude. Each entry under `storage["buckets"]` carries the number of the project holding that bucket, which comes from Terraform's output along with the bucket name. In the Python SDK:

```python
project_number = "123456789012"  # the project that calls Claude

client = anthropic.Anthropic()

client.beta.organization.providers.google.projects.data_controls.update(
    project_number,
    storage={
        "type": "enabled",
        "buckets": {
            "us": {
                "project_number": "BUCKET_PROJECT_NUMBER",
                "bucket_name": "YOUR_BUCKET_US",
            },
        },
    },
)
```

A platform with its own encryption key also passes `cmek`.